**Q: I've seen people type `/hookify` alone and also with a sentence after it. What's the difference?**

The `/hookify` command, the main command of Anthropic's hookify plugin, behaves differently depending on whether you pass arguments. With arguments, it treats your text as explicit instructions and creates a rule from them:

```
/hookify Don't use console.log in TypeScript files
```

Without arguments, it analyzes the recent conversation instead, looking for behaviors that you have corrected or been frustrated by:

```
/hookify
```

The first form suits a case where you can already state the unwanted behavior. The second draws on what has happened in the conversation, so no description from you is needed.